**Q: Can I toggle HIPAA on in Claude Enterprise, look around, and toggle it back off if it breaks our setup?**

No, it doesn't behave like a toggle. Enabling HIPAA on a Claude Enterprise organization is a one-way decision: after HIPAA is enabled and the Business Associate Agreement (BAA) is accepted, the change can't be reversed from organization settings. It also affects your setup, because certain settings across the organization return to their defaults as part of the move to a HIPAA-ready state. To find out what changes, read the onboarding modal and the Implementation Guide, which you can download during the enablement flow. You are required to review that guide and the BAA before accepting.